**`directoryRead` and host directory navigation**

`directoryRead` is the setting with which a server declares support for `resources/directory/read`, the method that lists a directory resource's direct children in SEP-2640 (Model Context Protocol Skills Extension, created 2026-04-23). When a skill's originating server declares it, the host guidelines say the host application SHOULD surface directory navigation to the model. A call to the host's `read_resource` tool that targets a directory resource can be routed to `resources/directory/read`. With `skill://` namespaces mounted as virtual paths, an `ls` of a mounted path becomes that same call.